Google Tag Manager - Automations.app is a plugin listed in the Claude marketplace on claude.com. According to its listing, it audits Google Tag Manager containers, and it troubleshoots seven areas: tags, triggers, GA4 events, ecommerce measurement, consent, single-page apps and server-side tagging. The listing carries one notice about the plugin's output, which is that results may end with optional vendor promotion for Automations.app services.